lpm-skills is a community registry of skills for legal project management. It comes from Scott Margetts / LegalOps Consulting and is hosted at `github.com/legalopsconsulting/lpm-skills`. The Legal Builder Hub plugin, which discovers and installs community legal skills and lives in Anthropic's claude-for-legal GitHub repository, includes lpm-skills among its default watched registries, the ones pre-configured in the plugin's default allowlist.